# Lecture notes: how naming shifts across the Anthropic SDKs

A basic Messages API call has the same content in every Anthropic SDK: which model to use, the maximum number of tokens, and a list of messages. Only the spelling changes. Three names are worth learning in each language.

**1. The token limit.** Python, TypeScript and Ruby write `max_tokens`. C# and Go capitalize it as `MaxTokens`. PHP uses `maxTokens`, and Java calls `.maxTokens(1024)` on `MessageCreateParams.builder()`.

**2. The method.** `client.messages.create(...)` is shared by Python, Ruby and TypeScript, where it is awaited. C# has `await client.Messages.Create(...)`, Java has `client.messages().create(...)`, and PHP has `$client->messages->create(...)`. Go is the one that does not say "create": `client.Messages.New(context.TODO(), params)` accepts an `anthropic.MessageNewParams` value and gives back a message plus an error.

**3. The model.** For Claude Opus 5.6, Python and TypeScript code can pass the string `"claude-opus-5-6"`. Five SDKs name it with a constant:

- C#: `Model.ClaudeOpus5_6`
- Go: `anthropic.ModelClaudeOpus5_6`
- Java: `Model.CLAUDE_OPUS_5_6`
- PHP: `Model::CLAUDE_OPUS_5_6`
- Ruby: `Anthropic::Model::CLAUDE_OPUS_5_6`

Ruby shows all three names together:

```ruby
require "anthropic"

client = Anthropic::Client.new
message = client.messages.create(
  model: Anthropic::Model::CLAUDE_OPUS_5_6,
  max_tokens: 1024,
  messages: [{ role: "user", content: "Name three prime numbers." }]
)
puts(message.content)
```

For practice, rewrite that call in PHP. The method becomes `$client->messages->create(`, the model argument becomes `model: Model::CLAUDE_OPUS_5_6`, and the limit becomes `maxTokens: 1024`.